Suppose a single job in Claude Code, such as auditing API endpoints for missing auth checks, deserves many subagents coordinated by a script, but the rest of the session should keep its current effort level. A direct request handles this: "run a workflow" or "use a workflow" is enough for Claude to write a dynamic workflow for the task. Permission checks and sandboxing still apply to the agents' tool calls exactly as they do elsewhere in the session. The shorthand for this opt-in is the `ultracode` keyword in a typed prompt, as in `ultracode: audit every API endpoint under src/routes/ for missing auth checks`.